**Troubleshooting: Claude Code with telemetry off or on a cloud provider**

Each entry below traces to Claude Code 2.1.251, released August 28, 2026.

**`/radio` is unavailable on Bedrock.**
Run `claude --version`. Version 2.1.251 made `/radio` available on Bedrock, Vertex AI, Foundry and Claude Platform on AWS, and also in sessions with telemetry disabled. An older installation predates that change.

**The PR badge in the footer needs investigating.**
On Bedrock, Vertex and Foundry, and whenever telemetry is off, the badge stopped using `gh pr view` in 2.1.251. It called the GitHub API directly, by way of `gh auth token`, `GH_TOKEN` or `GITHUB_TOKEN`, so those are the token routes to check.

**Browser permission prompts come from a different place.**
Before this release, a telemetry-disabled session that used Claude in Chrome relied on the Chrome extension's own prompts. From 2.1.251, browser actions always passed through Claude Code's permission checks, whether telemetry was on or off.

**Analytics are on before gateway sign-in.**
Earlier versions switched analytics off ahead of sign-in simply because managed settings forced gateway login or could not be read. Version 2.1.251 dropped that behavior. Analytics stayed off in two cases: once the user had signed in to the gateway, or when `DISABLE_TELEMETRY` was used. An administrator who wants analytics off before sign-in therefore needs `DISABLE_TELEMETRY`, because a forced gateway login alone no longer did the job.